**`auto` or `always_ask`? New custom tool in Claude Managed Agents. It sends an email, and a sent email can't be recalled.**

Use `always_ask`. For a new custom tool in Claude Managed Agents, that `permission_policy` fits three situations: a person must approve the call, you can't undo the tool's effects, or end-user text relayed to the agent should not be enough by itself to make the tool run. A sent email is the second case.

`auto` is the recommendation for a new custom tool when none of those applies and your client honors `evaluated_permission` on each `agent.custom_tool_use` event. Honoring it means running the tool only on `allow`, or on `ask` after your `user.tool_confirmation` approves it, and never running a denied call.